A tax-season rush is coming for a bookkeeping product with two divisions. One calls the Claude API directly and is already on the Scale tier. The other runs on Claude Platform on AWS. Both project more traffic than Scale's standard limits allow.

Limits above Scale belong to the Custom tier. The division using the Claude API should contact sales through the Rate limits page in the Claude Console (`platform.claude.com/spending/rate-limits`).

The other division takes a different route on the same page. On Claude Platform on AWS, and likewise on Claude Models on Google Cloud (Anthropic managed), an organization uses **Request higher limits** if that option is visible. On those two platforms the page shows **Custom tier** for every organization, whatever its actual usage tier.